How many attempts did a Claude app eval actually run, compared with how many it scored? A developer should be able to answer from the results data rather than discovering the gap on the bill. Retries after rate-limit or overloaded responses are invisible unless the runner logs them, so every attempt should be saved together with its retry count.